**Two signals for one kind of failure**

Checking for a single failure signal is not enough to cover schema mismatches on Claude Opus 5.6 and Claude Sonnet 5.6. As of Dec 21, 2026, Amazon Bedrock reported such a mismatch with a 400 error, rather than ending the response with the new stop reason `schema_enforcement_failed`. Because of that difference, "apps need to handle both", in the words of the changelog entry that Anthropic published that day about Structured Outputs v2.